**Q: First project on the Claude API. What would caching a 100,000-token prefix cost me on Claude Sonnet 5.5?**

Prompt caching stores a repeated prompt prefix so later requests read it at a lower rate. Claude Sonnet 5.5's list prices per million tokens are $2 USD for input, $2.50 USD for a 5-minute cache write, $4 USD for a 1-hour cache write, $0.10 USD for a cache read, and $10 USD for output. For 100,000 tokens, that works out to $0.25 for a 5-minute write or $0.40 for a 1-hour write, then $0.01 per read, against $0.20 each time as uncached input. Don't reuse the read price for other models: Claude Sonnet 5 reads cost $0.20 USD per million tokens.